**Getting a whole Claude API response as JSON in Go**

*While debugging I'd love to dump everything Claude sent back as plain JSON rather than poking at fields one at a time. Does the Go library have a quick way?*

Call `RawJSON()` on the response struct. In the Anthropic Go SDK, that method returns the whole response as a raw JSON string, so a single print statement shows all of it:

```go
message, err := client.Messages.New(context.TODO(), anthropic.MessageNewParams{
	MaxTokens: 1024,
	Messages: []anthropic.MessageParam{
		anthropic.NewUserMessage(anthropic.NewTextBlock("What is a quaternion?")),
	},
	Model: anthropic.ModelClaudeOpus5_6,
})
if err != nil {
	panic(err.Error())
}
fmt.Println(message.RawJSON())
```

If you later need just one property, call `Raw()` on its entry instead, as in `message.JSON.ID.Raw()`.